# Comparison: What Goes in the Report, What Goes in the Workbook, and What Gets Checked

The earnings-analysis skill in Anthropic's `anthropics/financial-services` repository describes two files for an earnings update: a DOCX report and an optional XLS model.

| DOCX report, by page | XLS model, if created |
|---|---|
| Page 1: earnings summary and quick takeaways | Quarterly model tab |
| Pages 2-3: detailed results analysis | Updated annual projections |
| Pages 4-5: key metrics and guidance | Revised DCF (discounted cash flow valuation) |
| Pages 6-7: updated investment thesis | Updated comps (comparable company) analysis |
| Pages 8-10: valuation and estimates | |
| Pages 11-12: appendix, if needed | |

The two columns are independent lists, and their rows do not correspond.

Before publishing, the skill's quality checklist examines the report from two angles among others: what it says and how it is presented.

| Content checks | Formatting checks |
|---|---|
| Beat or miss clearly stated and quantified | Summary box and key bullets on Page 1 |
| Key drivers explained, not just "strong performance" | Source lines on all tables |
| Updated estimates provided, old vs. new | Estimates table showing old vs. new |
| Price target updated or explicitly maintained | All figures numbered and captioned |
| Rating confirmed or changed, with rationale | 8-12 charts embedded throughout |
| Guidance analyzed, if provided | Length of 8-12 pages |
| Thesis impact assessed | |

Old versus new estimates appear in both columns. The content check asks that the revision be provided, and the formatting check asks that the estimates table display it.